**`klaviyo-api-readonly`**

`klaviyo-api-readonly` is a skill included in Klaviyo Skills – Automations.app, a plugin listed in the Claude plugin marketplace. The listing says it can design or review access to Klaviyo data, with two conditions on that access: it is authorized and it is read-only. The skill does this work using current API revisions, minimal scopes, cursor pagination and rate limits.